Something odd shows up in a translation agency's delivery portal. A customer's original glossary was mounted into the agent's session as input, the agent wrote three translated documents, and yet the portal's file listing has four rows. The download loop tries to fetch all four.

This is expected in Claude Managed Agents. In the Python SDK, `client.beta.files.list` scoped to a session returns the outputs the agent wrote to `/mnt/session/outputs/` and also the files you mounted yourself. Each entry has a `downloadable` field, and code that gathers outputs should pass over any entry where it is false.

```python
files = client.beta.files.list(
    scope_id=session.id,
    betas=["managed-agents-2026-04-01"],
)
outputs = [f for f in files.data if f.downloadable]
for f in outputs:
    file_content = client.beta.files.download(f.id)
```

Filtering on `f.downloadable` keeps the portal from treating the mounted glossary as something to download, with no need to compare file names.